A 73% cost increase is what one history-management feature produced on Anthropic's short, 20-issue triage run, where none of the techniques saved much. That feature, context editing, made no difference on the longer run, whereas compaction cut 32% and a prune in the agent's code cut 39%. All figures come from an earlier Claude model without preserved thinking, and the prune is not for models that have it. These three techniques are Claude Platform's context lifecycle levers, and their payoff depends on a sufficiently long session.